**Prefix checks on thinking blocks, before and after compaction**

When a Claude Messages API conversation sends an earlier thinking block back, the API can check it against what came before it in the prompt. An edit to that earlier material can make the block fail the check. With `prefix_mismatch_behavior` set to `"error"`, such requests got a 400 error in Anthropic's test of November 9, 2026.

That test ran on the Claude API with Claude Opus 5.5 and Claude Fable 5.2, adaptive thinking, `high` effort, no caching, one tool defined, and `tool_choice` set to `none`, using one conversation of each kind per model. In a conversation that had never been compacted, three edits were each rejected with the 400 error: adding a tool to `tools`, rewording the system prompt, and deleting a text block from an earlier user turn.

Compaction, which summarizes the context once the prompt passes a token threshold, did not lift the check. With a trigger of 50,000 tokens, a first request of about 55,700 tokens produced a reply made of a compaction block and then a thinking block. Returning that reply with one new user turn and nothing else altered went through. Adding a tool or rewording the system prompt on that same request drew the 400 error.

An accepted edit elsewhere is no guarantee. Anthropic's October 2026 prompt-cache tests on Claude Fable 5.1, Claude Opus 5.5, Claude Sonnet 5.5, and Claude Haiku 5.5 edited system prompts while sending thinking blocks back, and succeeded only because `prefix_mismatch_behavior` was unset and the API let the failing blocks through. On the Claude API, all four of those models can return a 400 error for that edit.